Take five claude.ai projects in one Claude Enterprise organization: a classic project, a project in the new projects experience, an archived project, a deleted project, and a project protected with trusted devices. A system that labels projects for spend reports can read and change the labels on the first three. Requests about the deleted project and the protected project end in a `404` error, and other projects can return that error too. This is the coverage of the Admin API's project tag endpoints, a beta feature for eligible Claude Enterprise organizations.